A security reviewer is asked to approve an agent that reads text from government sites and outside vendors. Her first question is which part of the system sees that outside text and what that part can do.

Reg Monitor, a Managed Agent template in Anthropic's claude-for-legal repository, treats regulatory feed content as untrusted input. That covers Federal Register entries, agency RSS posts and paid feed alerts. The design uses three-tier isolation, and only one worker, `feed-reader`, touches untrusted documents.

`feed-reader` is kept narrow. It has only the `Read`, `Grep` and `WebFetch` tools and no connectors. What it passes onward is length-capped, schema-validated JSON. The other two tiers, `materiality-filter` with the orchestrator and then `digest-writer`, do not touch untrusted documents, so the worker holding write access is separate from the one reading feeds.